**Q: My Terraform-managed agent on Amazon Bedrock needs to use a memory store. Is having the store enough? Also, what do I put for the model?**

**A:** Having the store isn't enough. For Claude Managed Agents on Amazon Bedrock, configured through the Anthropic Terraform provider (`anthropics/anthropic`, in beta) with `platform = "bedrock"`, an agent can use a memory store only when its `tools` include the memory toolset. Entries in `tools` are keyed by type, so add this one:

```hcl
{ memory_toolset_20261030 = {} }
```

For the model, give an inference profile ID. One example is `us.anthropic.claude-sonnet-5-5`. That is the form an agent's model takes on Amazon Bedrock.